Three tools, `ask_account`, `ask_deal` and `generate_brief`, appear together on one plugin listing in the Claude marketplace. That listing says the plugin helps teams ask questions and generate briefs from Gong AI OS data, along with surfacing risks, objections, next steps and stakeholder context. Anyone who meets these three tool names in a Claude workflow is looking at the toolset of the Gong plugin.